**A Claude Code session that hangs after you submit a prompt**

If a Claude Code session stalls right after a prompt goes in, a stuck hook may be the cause. One hook event sits in front of every prompt and holds up model processing until its handler completes: `UserPromptSubmit`. Its default limit is 30 seconds. A slow but working handler can be allowed extra time through the `timeout` field of its hook entry.